Deciding which PingOne users should access Claude comes at the end of PingOne single sign-on setup. The admin picks that group of users and assigns it, enables the application created for Claude, and clicks "Save." PingOne calls such a group a user population, and the assignment is made under Populations.